Claude Code's PowerShell tool, which lets Claude run PowerShell commands natively, is in preview and has two known limitations during that period. First, PowerShell profiles are not loaded for the commands it runs. Second, sandboxing is not supported on Windows. The profile limitation is listed without a platform condition, while the sandboxing limitation is specific to Windows.